**Where does the text go in a mid-session system event?**

*Python, Claude Managed Agents. I have one sentence of system context to add. Which key holds it, and how is the whole thing nested?*

There are two lists. The outer `events` list holds the event, whose `type` is `system.message`. Inside the event, a `content` list holds text items, each with `"type": "text"` and the sentence under `text`:

```python
event = {
    "type": "system.message",
    "content": [
        {"type": "text", "text": "The user's current timezone is America/New_York."},
    ],
}

client.beta.sessions.events.send(session.id, events=[event])
```

The `content` list accepts between 1 and 1000 text items, so an empty list falls outside the range and a single sentence needs just one item. The agent's primary model has to support `system.message`; otherwise the event is rejected with `model_does_not_support_mid_conversation_system`.